**Prompt caching savings on Claude Sonnet 5.5**

Prompt caching saved 86%, a factor of 7.3, when Anthropic re-priced recorded token counts from Claude Sonnet 5.5 triage sessions. Each session was one conversation of 40 requests, using the 5-minute cache with no pauses. At list prices as of October 12, 2026, a session averaged $0.51 USD, against $3.70 USD with every input token billed at the input price. At the launch cache-read price of $0.20 USD per million tokens the saving is 82%, so the gain over Claude Sonnet 5's 83% comes from the lower cache-read price.